**"Approve again" and "link again" in Linked billing**

Linked billing, in beta under Claude Platform OAuth, lets customers pay for a product's Claude usage through their own Claude organization. Two terms recur when an app that customers already use is changed:

* **Approve again** means sending the customer through the same approval as when they first linked. Their existing user profile is used, and they aren't unlinked first.
* **Link again** is a separate procedure. The "Link a customer again" guide describes it and covers each case.